Two limits bind how Anthropic, PBC may use work contributed to its Rust SDK: no use contrary to the public benefit, and no use inconsistent with the company's bylaws as they stood when the Contribution was made. Anthropic, PBC gives this commitment in exchange for the Contributor accepting terms that cover Contributions both present and future. The exchange is set out in the Anthropic SDK for Rust's Individual Contributor License Agreement, v2.2.